An estimator walks out of a homeowner's house after a good meeting. She wants to leave a note on the job, book a follow-up visit, draft a quote and mark the deal as further along, all before she drives to the next address.

The Trussi AI plugin lets Claude do more than read the Trussi roofing CRM. It can take four kinds of action: add comments, create calendar events, create quotes, and move projects through the pipeline. These actions happen with the user's own permissions, so the estimator can do through Claude what her Trussi account allows. According to the plugin's listing, read and write are separate scopes approved when connecting, so making changes depends on approving the write scope.